An IT administrator, Mireille, tracks her organization's Anthropic credentials in a hand-kept spreadsheet. She wants a small C# tool that lists the administrative keys apart from the others and removes old ones.

The Anthropic C# SDK covers the listing half. Version 13.21.0 (2026-12-14) added listing Admin API keys, a `key_type` field, and filtering of the API key list by type and by principal. It also added reading, updating and deleting Admin API keys.

The removal half did not last. A week later, version 13.24.0 (2026-12-21) removed the endpoint that deletes Admin API keys. Mireille can build her inventory on the list filters and `key_type`, and she can read and update Admin API keys, but she should not plan the tool around the delete call that 13.21.0 introduced.